A team that wants to replace a fixed thinking budget with adaptive thinking and effort, without switching Claude models, needs a model that supports all three options. On Claude Platform, three models do: Claude Mythos Preview, Claude Opus 4.6, and Claude Sonnet 4.6. The fixed budget is extended thinking, set with `budget_tokens` and thinking type `"enabled"`. It still works on the two 4.6 models but is deprecated on them.